Working from a hotel, a game developer types a prompt into Claude Code and watches nothing happen for a while before an error appears. The silent pause is Claude Code retrying with backoff. Nothing answered at the base URL of his studio's LLM gateway, the proxy between Claude Code and the model provider, either because the address is wrong or because a VPN or firewall blocks the path.

The message reads `Connection refused — a firewall or proxy may be blocking it (ConnectionRefused)` when nothing answers at the address, or `Can't reach the API server — check your internet or DNS (ENOTFOUND)` when the hostname doesn't resolve. The code in parentheses varies. A curl test request to the gateway fails immediately with the same cause, which saves waiting through retries. He then confirms the URL and network path with the gateway team.